Narrowing or broadening an allow or block rule for Claude's network traffic doesn't call for a new rule with a new ID. In the Claude Tag API, a beta for Claude Enterprise organizations only (header `experimental-claude-tag-2026-10-21`), such a rule is a Bundle's domain entry, and it can be edited in place. Whatever the request doesn't mention stays as it was. Lists are the place for care, because a list of hosts or methods that you send takes the place of the old one instead of being merged into it. This in-place edit is a domain entry update.